An AI-written draft of a context document may leave things out, and it needs to be convenient to paste into later sessions. For those reasons the person goes over the draft with Claude, or whichever AI assistant produced it, fills any gaps, and asks for a format that makes copying and reuse easy. These are the finishing steps for a builder brief in "AI Fluency for builders", a Claude Academy course for product people, designers and makers.